**Approval in the Claude Small Business plugin**

The Small Business plugin puts Claude to work across a business's accounting, payments, CRM, email and other tools on Pro, Max, Ultra, Team and Enterprise plans. Its skills, the task-specific instructions Claude follows, only draft, propose and stage work. Nothing sends, posts or pays until the user approves it. The `/pay-the-bills` skill, for example, lines up a payment run and leaves it for the user's OK.